**Q: Custom Claude Desktop deployment. Where do I see token usage?**

Open Settings and go to the Usage page. Claude Desktop v1.24012.0 (2026-07-21) added that page for custom deployments, as one of its changes for third-party (3P) deployments. It shows token usage across three parts of the app: Chat, Cowork, and Code.

The page is separate from the `/usage` and `/cost` commands that the same release added to Cowork tasks. Those commands show an inline card with plan limits and one session's usage, while the Usage page in Settings spans Chat, Cowork, and Code.